Before adding a memory plugin to his bike shop's customer assistant, Henrik wants the full inventory of actions it would give Claude. He especially wants to see whether stored items can be corrected and removed as well as added.

The Claude marketplace listing for Mem0, a plugin for persistent memory across sessions, shows 11 tools. A tool is a named action that Claude can call.

```
add_memory
search_memories
get_memories
get_memory
update_memory
delete_memory
delete_all_memories
list_entities
delete_entities
list_events
get_event_status
```

Seven of the names refer to memories, two refer to entities (`list_entities` and `delete_entities`), and two refer to events (`list_events` and `get_event_status`). On Henrik's point, the set includes `update_memory` along with three delete tools: `delete_memory`, `delete_all_memories` and `delete_entities`. This matches the listing's statement that Claude can search, update or forget memories as new information comes in.